**Zero is an error, not "unlimited"**

A developer who wants the longest possible tool content from a local session transcript (a session on a user's machine, read through the Compliance API for Claude Enterprise) might try `0` as the cap. That request fails with 400 Bad Request. The value that works is `-1`, which lifts the 10,000-byte default to the server maximum of about 1 MiB per string. An oversized number gains nothing more, since it is clamped to that maximum. These rules apply to both caps on `GET /v1/compliance/apps/sessions/local/{session_id}/messages`: `tool_use_input_max_bytes` and `tool_result_max_bytes`.